`auth`, when included in a Claude Tag API credential update (beta, Claude Enterprise organizations only), must state the credential's current `type`; that value can't change. How the rest of the object is applied depends on the type. With `bearer` and `basic`, the object you send replaces the stored one entirely. With `gcp_service_account_key` and `oauth2_jwt_bearer`, only the fields present are changed, and `null` resets an optional field. Using a different type means deleting the credential from the Bundle and adding a new one.